### Permissions for a test-teardown job

*After integration tests on Claude Platform on AWS, our teardown removes files, skills, batches, user profiles, sessions and a telemetry destination. What should its role list?*

Each of those `DELETE` routes has its own `Delete` action under `aws-external-anthropic`:

| `DELETE` route | Action |
| --- | --- |
| `/v1/files/{id}` | `DeleteFile` |
| `/v1/skills/{id}` | `DeleteSkill` |
| `/v1/messages/batches/{id}` | `DeleteBatchInference` |
| `/v1/user_profiles/{id}` | `DeleteUserProfile` |
| `/v1/sessions/{id}` | `DeleteSession` |
| `/v1/organizations/telemetry_destinations/{id}` | `DeleteAccountTelemetryDestination` |

The last one is account-scoped: a workspace ARN has no effect on it, so its statement needs `Resource: "*"`. Note also that `DeleteSkill` covers the skill's own route; removing a single skill version needs `UpdateSkill`.